**Questions from a team outgrowing its Claude Fable throughput**

**How many tokens per minute does Fable allow on the Claude API?**

| Tier | Input tokens per minute (ITPM) | Output tokens per minute (OTPM) |
| --- | --- | --- |
| Start | 500,000 | 100,000 |
| Build | 1,500,000 | 300,000 |
| Scale | 4,000,000 | 800,000 |

Claude Fable 5.2 gets these numbers by itself, and Fable 5.1 and Fable 5 get them jointly. Claude Mythos 5.2, 5.1, and 5 aren't covered; they share their own limits.

**Does running Fable 5.1 beside Fable 5 give two allowances?**

No. Models grouped together share request, input, and output limits, along with any limit increase or workspace rate limit. The other shared groups are Opus 5.6 with Opus 5.5, Sonnet 5.6 with Sonnet 5.5, and Opus 4.x, which means Opus 4.8, 4.7, 4.6, and 4.5 (Opus 4.5 is deprecated on the Claude API). Fable 5.2, Opus 5, Sonnet 5, Sonnet 4.6, Haiku 5.5, and Haiku 4.5 each stand alone.

**Can input throughput grow without a higher limit?**

Yes, through prompt caching, because tokens read from the cache don't count toward default ITPM. Good candidates are system instructions and prompts, large context documents, tool definitions, and conversation history. The Usage page in the Claude Console (`platform.claude.com/spending/api-usage`) shows the cache hit rate.

**What comes after Scale?**

The Custom tier. Contact sales from the Console's Rate limits page. On Claude Models on Google Cloud (Anthropic managed) and Claude Platform on AWS, choose **Request higher limits** on that page if it appears.